**Hi all, our nightly Ruby script creates a Claude Managed Agents session each run and they're piling up. How do I clean one up at the end, and should I be removing the agent too?**

Delete the session by passing its ID to `client.beta.sessions.delete`:

```ruby
session = client.beta.sessions.create(
  agent: agent.id,
  environment_id: environment.id,
  async_tools: {type: "enabled"}
)

# ... do the nightly work ...

client.beta.sessions.delete(session.id)
```

Keep the agent. Agents are persistent objects that you create once and refer to by ID, so each night's run should start a new session with the stored agent ID. Environments have their own separate calls in the Ruby SDK, and `client.beta.environments.delete` works only if no sessions reference that environment.